A mid-conversation `role: "system"` message on the Claude API is an instruction appended to `messages` that carries system-prompt authority. On models with preserved thinking, such as Claude Fable 5.2, it joins the record against which later `thinking` blocks are checked. Because it is added at the tail, nothing already sent changes and no earlier thinking is invalidated. A change delivered this way has the same strength as re-rendering the top-level prompt.

```json
{"role": "system", "content": "Primary working directory: /repo/worktrees/x (was /repo)"}
```